Timing logs from a flower-delivery dispatcher show that its Claude API calls are quick while the tools are slow. The address lookup runs again for the same depot on every route, a traffic service occasionally hangs, and an analytics write holds up each reply.

Here the agent loop gets shorter by making the tools faster, and there are three ways to do it. Cache the results of repeated lookups, so the depot's address is resolved once. Add timeouts, so a hung traffic request can't stall the task. Move slow tools off the critical path, the chain of steps the answer has to wait for, where the task allows it. The analytics write qualifies because the route doesn't depend on it. A tool whose result Claude needs for the next step has to stay on that path.